`tunnel-client` is the tunnel client image of the current MCP tunnel release for Claude Enterprise. It is one of two images in that release, the other being `tunnel-gateway`, which is the proxy. Anthropic's release workflow signs both. Helm chart 2 from the MCP tunnels research preview has no counterpart to `tunnel-client`: that chart, named `mcp-tunnel`, has the proxy image `mcp-proxy` but no tunnel client image at all.